**DPoP on the MCP roadmap**

DPoP stands for Demonstrating Proof of Possession, and it is one of the deliverables listed in the Model Context Protocol (MCP) roadmap last updated 2026-11-16. The Agent Identity Working Group, which is forming during this roadmap period, is assigned two jobs for it: finalize the DPoP specification and concentrate on getting it widely adopted. The item sits in the Agent Identity and Enterprise-Ready Security priority area. It is a plan rather than a firm commitment and could be deferred or delivered differently.